**I assumed `calendar:write:event` is also the listed scope for moving or importing a Zoom Calendar event. Is that right?**

No, those operations are listed under scopes of their own. In the granular OAuth scopes reference that ships with the Zoom plugin (Anthropic's knowledge-work-plugins repository), moving an event from one calendar to another uses `calendar:write:move_event`, and importing an event into a calendar uses `calendar:write:import_event`. Two more specialized operations are also separate: quick adding an event uses `calendar:write:quick_add_event`, and listing all instances of a recurring event uses `calendar:read:instance_event`. Each of the four has an `:admin` variant, for example `calendar:write:move_event:admin`. The `calendar:write:event` scope is the one listed for inserting a new event.